**Q: Old code here sends `fast-mode-2026-02-01` on every fast mode call, to Claude Opus 5.5, Opus 5 and Opus 4.8. Will anything break if I leave it alone?**

Nothing breaks, and two of those models still depend on it. On October 15, 2026, fast mode left research preview for Claude Opus 5.5. From that date no access request was needed, the beta header became optional, and requests that still included it kept working. Claude Opus 5.5 also received a default fast mode rate limit in the Start, Build, and Scale usage tiers.

Claude Opus 5 and Claude Opus 4.8 were not part of that change. Fast mode on them remained in research preview, so keep sending `fast-mode-2026-02-01` with fast mode requests to those two models.